Very long inputs do not force a team off Azure: a context window of one million tokens is among the features offered when Claude is accessed through Microsoft Foundry. An SDK is not mandatory for calling it either. Plain HTTP requests, for example from cURL, work alongside Anthropic's client SDKs and the `ant` command-line tool. All of these routes lead to Claude in Microsoft Foundry, and the feature is known as the 1M-token context window.